**Connections that close before login in an SSH server's log**

An administrator reviewing the SSH server's log on a remote machine may see connections that end before anyone logs in. If people use that machine for Claude Desktop SSH sessions, where Claude Code runs on the remote side, one possible explanation is a port check: a connection is opened to the SSH port, no data is sent, and it is closed. Those checks are Claude Desktop's tests of the SSH port.